Two colleagues at a game studio come to the same tool in different states. Hana has already written out the work for each agent, and Marcus has only a rough idea. The multi-agent-swarm plugin's launch command, a Claude Code example in the command-development skill of Anthropic's plugin-dev plugin, handles both through the second question of its interactive mode.

```markdown
Question: "How would you like to define tasks?"
Header: "Task setup"
Options:
  - File (I have a task list file ready)
  - Guided (Help me create tasks interactively)
  - Custom (Other approach)
```

Hana picks File. The command then asks for the file path and validates that the file exists and has the correct format. Marcus picks Guided, which starts iterative task creation, a loop of questions about each agent in turn. Custom is there for anyone who wants another approach. The question is asked through the AskUserQuestion tool.